**Q: I run a small shop and can't code. Are people like me actually the ones using Emergent, and what do they tend to spend?**

Small businesses automating their operations are one of four customer groups that Anthropic's case study on Emergent names. The other three are founders building MVPs (minimum viable products), product managers creating internal tools, and domain experts developing industry solutions. On cost, the case study says that customers of Emergent's Claude-powered coding platform typically pay $25-50 monthly, and that the applications they build would traditionally cost $50,000+ in development fees. Both numbers are the case study's figures at the time it was written.